Lena, a tooling engineer, wrote a script to copy Claude's draft files out of the temp folder. It searches for the most recently modified directory and hopes that is the right one, which fails whenever two Claude Code sessions run side by side.

The directory she is hunting for is the session scratchpad, where Claude keeps temporary files that don't belong in the project. Each session has its own, and Claude Code offers two direct ways to get the path.

For automation, she should run her script as a hook, which is a script that Claude Code runs at a specific point in a session. Hooks receive the current session's scratchpad path in the `scratchpad_dir` field. For a one-off look, she can simply ask Claude for the exact path.

A scratchpad requires a claude.ai sign-in, the Anthropic API, and `enableArtifact` not set to `false`.